# The Legal Productivity Plugin: Purpose, Audience and Limits

Anthropic's GitHub repository anthropics/knowledge-work-plugins contains the Legal Productivity Plugin, an AI-powered productivity plugin for in-house legal teams. Its primary home is Cowork, Anthropic's agentic desktop application, and it also works in Claude Code.

Five kinds of work are automated: contract review, triage of non-disclosure agreements (NDAs), compliance workflows, legal briefings and templated responses. All five can be configured to an organization's specific playbook and risk tolerances. A playbook, in this setting, is the set of standard positions that a legal team takes in negotiation.

The plugin names four target personas, each with its own typical tasks:

| Persona | Typical work |
|---|---|
| Commercial Counsel | Contract negotiation, vendor management, deal support |
| Product Counsel | Product reviews, terms of service, privacy policies, intellectual property (IP) matters |
| Privacy / Compliance | Data protection regulations, reviews of data processing agreements (DPAs), data subject requests, regulatory monitoring |
| Litigation Support | Discovery holds, document review prep, case briefings |

One limit applies to all four groups. The plugin's disclaimer states that it "assists with legal workflows but does not provide legal advice." It tells users to "Always verify conclusions with qualified legal professionals," and it adds that licensed attorneys should review AI-generated analysis before anyone relies on it for legal decisions. A case briefing prepared for Litigation Support and a contract analysis prepared for Commercial Counsel therefore both go to a licensed attorney before a legal decision rests on them.